**Claude Tag and @Claude**

Claude Tag is added to a channel as @Claude. Getting started means adding @Claude to the channel and seeing what it can read there. With Claude Tag in a team's channel and the team's tracker connected, the team can set up a routine, which is work Claude repeats on a schedule, such as posting a draft weekly status digest built from the channel's threads.